The top 3-5 highest-severity issues in a reviewed piece of content get a before/after treatment, in which the original text appears along with a suggested revision. Claude is told to place these comparisons under the heading Revised Sections. The instruction comes from brand-review, the skill that checks content against brand guidelines in the marketing plugin of Anthropic's knowledge-work-plugins repository.